**We reach Claude through a cloud provider. Is thinking only a first-party API feature?**

*I had it filed as a beta that hadn't reached the clouds.*

Claude's thinking feature, configured with the `thinking` request field, has stable status on all of these:

- Claude API
- Amazon Bedrock, including bedrock-runtime
- Claude Platform on AWS
- Claude Models on Google Cloud, both Anthropic managed and Google managed
- Microsoft Foundry

The feature is also eligible for ZDR (zero data retention), with the exception that restrictions apply to Covered Models. A few options inside `thinking` do remain in beta: `block_binding` needs `thinking-binding-controls-2026-08-01`, `display: "updates"` needs `thinking-display-updates-2026-08-18`, and `display: "titles"` needs `thinking-display-titles-2026-12-01`. Which `type` values are accepted varies by model.